# Operating the Claude Tag API: keys, competing edits, and removals

Claude Tag is Claude working as a teammate in Slack: a person mentions Claude in a channel, and Claude replies in the thread. The Claude Tag API, a beta that uses the `experimental-claude-tag-2026-10-21` header, lets an organization's own systems configure and audit those channels. Three properties shape how it should be operated.

**Key ownership.** Requests authenticate with an Enterprise Admin API key. That key is the property of the organization rather than of the person who made it, so it continues to function after that person departs. A credential with that lifespan needs careful handling: it should not be shared, and it should never be checked into source control.

**Shared control of settings.** The API is one of three places where Claude Tag settings change. The other two are claude.ai and Slack. None of the three outranks the others. Whichever change arrives later takes effect, so a value written by a script in the morning can be replaced by a person's edit in the afternoon. Claude Tag read-only mode exists for teams that want to limit this, and it stops most manual changes.

**Permanent removal.** Taking a channel out of Claude Tag deletes that channel's sessions and its memory, and no undo exists. Setting up a channel again through the API is a different matter from restoring it: the earlier removal still stands, so any automation that removes channels deserves more review than automation that only reads or adjusts settings.